**Design note: a summary index for legal documents with Claude**

*Pattern:* Summary Indexed Documents, a Retrieval-Augmented Generation (RAG) approach from the Claude Cookbook guide "Summarization with Claude" (August 7, 2024), implemented in Python.

**State.** One class holds the index. Its constructor receives a Claude client and starts two empty lists, one of dicts for the documents and one of strings for their summaries.

```python
class LegalSummaryIndexedDocuments:
    def __init__(self, client):
        self.client = client  # Claude client
        self.documents: list[dict[str, str]] = []  # List of docs to store
        self.summaries: list[str] = []

    def add_document(self, doc_id: str, content: str):
        self.documents.append({"id": doc_id, "content": content})
```

Callers load the corpus through `add_document`, passing an identifier and the text.

**Pipeline.** The work proceeds in five stages:

- *Document summarization* produces a concise summary per document.
- *Context window optimization* ensures that the summaries all fit in the model's context window.
- *Relevancy scoring* asks a model to rank each summary against the query.
- *Reranking* is optional.
- *Answering* responds to the query at hand.

**Decision 1: summarize only part of each document.** The first stage queries a subset of the text and summarizes it quickly. It does not process the full document.

**Decision 2: treat the context window as a limit on the whole set.** The requirement covers all summaries, so their combined size needs checking against the language model's context window as the corpus grows.

**Decision 3: keep reranking separable.** A pipeline is complete without it. When it is enabled, it takes the top-K results (the K best-ranked documents) and refines and compresses them further. The purpose is to present the model with the most concise and relevant information before it answers.